**Migration plan: replacing a homegrown token table with Claude Managed Agents vaults (Python, beta)**

Many agent products begin with a database table of user tokens that gets read and forwarded on every request. Vaults, a beta feature of Claude Managed Agents, let you retire that table. You register each third-party credential once and afterward point to it by ID when you create a session. Three chores disappear: operating a secret store, transmitting tokens with each call, and working out which end user an agent was acting for.

**Step 1. Keep one agent and split users by session.** The vault reference is a per-session parameter, so the `agent` resource can stand for your product while each `session` stands for a user.

**Step 2. Create one vault per user.** A vault is the set of credentials associated with one end user. The optional `metadata` tag can carry your existing user key so you can map the vault back to your records.

```python
vault = client.beta.vaults.create(
    display_name="Alice",
    metadata={"external_user_id": "usr_abc123"},
)
print(vault.id)  # "vlt_01ABC..."
```

**Step 3. Move each token into a credential.** Call `client.beta.vaults.credentials.create(vault_id=vault.id, display_name=..., auth={...})`, and set `auth["type"]` to the kind of credential you are storing.

**Step 4. Remove any code that reads secrets back.** The values `token`, `access_token`, `refresh_token`, `client_secret` and `secret_value` are write-only. No API response returns them, so a vault cannot serve as a place to look a token up later.

**Step 5. Rewrite your revocation path.** Vaults and credentials are scoped to the workspace, which means any API key with access to that workspace can reference them at session creation. Where your old code dropped a table row, the new code deletes the vault or the individual credential to revoke access.